Recruiters at Jonas's staffing firm want a company logo behind them during interviews held in the Zoom meeting built into their web app. It works on some laptops and not on an iPad, and Jonas, the product manager, needs to tell people what to use.

The zoom-meeting-sdk-web skill in the partner-built Zoom plugin (anthropics/knowledge-work-plugins) covers virtual background in the Zoom Meeting SDK for Web in two places. Its browser support matrix lists the feature as supported on Chrome, Firefox and Edge, and not supported on Safari, iOS or Android. That accounts for the iPad.

Its troubleshooting table is narrower. When virtual background is not working, it says the feature requires SharedArrayBuffer plus Chrome or Edge. SharedArrayBuffer is a browser feature enabled by the headers `Cross-Origin-Opener-Policy: same-origin` and `Cross-Origin-Embedder-Policy: require-corp`. Chrome or Edge, on a page with those headers, satisfies both tables.